SDK and host implementations of the Model Context Protocol (MCP) Skills extension meet the Skills Over MCP Working Group's implementation goal by passing the scenarios that apply to them. Pull request 330 in the modelcontextprotocol/conformance repository on GitHub, merged on September 11, 2026, two days before SEP-2640 (the Skills Extension proposal) was merged, carried these Skills conformance scenarios.